**`terraform destroy` errors out on an Anthropic resource**

A `terraform destroy` run can end in an error where you expected an Anthropic resource to be archived or deleted, even if you never configured a safeguard. One cause is deletion protection, which certain resources in the Anthropic Terraform provider have enabled by default. For those resources, the normal destroy behavior takes place only once the protection is off, and destroy keeps stopping for as long as it remains on.